**The `'overloaded'` error value in the TypeScript Agent SDK**

`'overloaded'` is one value of `SDKAssistantMessageError`, the TypeScript Agent SDK type used for an assistant message's `error` field. It appears on `api_retry` events when the API returns a 529 because the server is at capacity. It is not the value to check when an HTTP 529 ends the turn, because the assistant message then carries `'server_error'`. Quota limits are separate again: a 429 against your quota is reported as `'rate_limit'`.

```typescript
if (message.type === "assistant" && message.error === "server_error") {
  console.log("Server error; an HTTP 529 that ends the turn lands here");
}
```